**The `env` key in managed settings: limits in Claude Desktop**

The `env` key in Claude Code managed settings holds environment variables, such as `CLAUDE_CODE_ENABLE_TELEMETRY` and the `OTEL_*` variables that export telemetry from Code tab sessions. In Claude Desktop's local, SSH, WSL and Cowork sessions, three things can't be done through `env`: choosing a provider, choosing the session's model, and setting `CLAUDE_CODE_DISABLE_FEATURE_FLAGS`.